An IT coordinator at a community college keeps a short inventory of what each add-on brings into Claude before recommending it to tutors. A tutor has asked about the flashcard plugin, and the coordinator wants to record precisely which tools it exposes.

The Quizlet plugin, which makes flashcards from a prompt, file or set of notes inside Claude, lists two tools on its Claude marketplace page:

```
generate-flashcards
get-flashcards-generation-status
```

Going by their names, the first is the one that creates flashcards, and the second reports the status of a flashcard generation. Those two entries are the whole tool list shown for Quizlet, so the coordinator's inventory line can name both exactly as written, hyphens included, next to the plugin's tagline, "Flashcards, instantly".